**A tunnel holds at most two CAs, so I'd like to free a slot when we drop an install from our Claude Enterprise MCP tunnel. Which CAs are safe to revoke?**

Only those that nothing else uses. Once a certificate authority (CA) is revoked, requests fail immediately on every install that still uses it, and they keep failing until an Owner adds the CA again or you replace it.

Work from the fingerprints you recorded before stopping anything. Leave each CA recorded for a remaining install or added Docker Compose host. Leave, too, any new CA that one of them still has to move to. The departing install's other fingerprints go to an Owner (Owner or Primary Owner), who matches and revokes them under **Certificates**.